Customers of a white-label support bot type the sites it may consult into an admin form. One customer wants only the blog section of its website used, and many paste full web addresses. The developer must decide what format to store.

These values feed `allowed_domains` or `blocked_domains` on the web search tool in Claude's Messages API, and both lists use the same format. An entry is a bare domain, optionally followed by a path, with no scheme. `example.com` and `example.com/blog` both have the correct form, while anything starting with `https://` does not.

The form should therefore strip the scheme and keep the path. The blog-only customer's tool entry becomes:

```json
{
  "type": "web_search_20250305",
  "name": "web_search",
  "allowed_domains": ["example.com/blog"]
}
```

The form should also permit only one kind of list per bot, since a request with both lists returns a 400 error.